/doctor is one of two commands in the Testing plugin, the Claude marketplace plugin that connects Claude to the Kobiton mobile testing platform; the other is /setup. Running /doctor performs health checks on the Kobiton automate plugin. The checks are read-only, and they cover three things: the CLI (command-line interface), the credentials and the profile.

```
/doctor
```